Olu, a founder preparing to raise money, has a table in Grasp holding a few hundred investors. He has time for perhaps fifteen serious conversations, so the table has to shrink and the names that remain need an order.

The Grasp plugin for Claude, listed in the Claude marketplace for deal-work workflows, handles that reduction with its `screening-and-shortlisting` skill. It screens and shortlists Grasp tables or universes, the broad pools of candidates, into outputs that are qualified, prioritized, ranked or top-N, where N is a set number of leading entries. Olu's case is a top-N output with N at fifteen. Investors are one of eight kinds of entry that the skill works across; the others are companies, buyers, targets, peers, competitors, acquirers and deals. Assembling the original long list is described under a separate skill, `creating-tables`.